**Pagination and app-initiated tool calls in MCP Apps**

Pagination and app-initiated tool calls keep an MCP App's first tool result small. An MCP App is a widget rendered with a Model Context Protocol (MCP) tool call. Paginating means returning a summary or the first page of data and letting the user request more through follow-up interactions. App-initiated tool calls are made from within the widget and load additional data as the user explores. Both help stay under approximately 150,000 characters, above which claude.ai and Claude Desktop write the result to an active code execution sandbox and the app never hydrates.